# Troubleshooting: after archiving a memory store on Amazon Bedrock

These entries cover the beta archive operation for Claude Managed Agents memory stores on Amazon Bedrock. A memory store is a named container for agent memories.

**"I archived the wrong store. How do I reverse it?"**
There is no reversal. A call to `POST /anthropic/v1/memory_stores/{memory_store_id}/archive` can't be undone. The preventive measure is to verify the `memstore_...` ID before sending the request.

**"My job sent the archive request for the same store twice."**
The duplicate did nothing further. When the target is already archived, Amazon Bedrock's archive endpoint hands the store back without changing it.

**"I'm not sure which store the call touched."**
Read the response, which is the memory store object. In the sample 200 response its fields are `id`, `name`, `description`, `metadata`, `type`, `backend`, `created_by`, `resource_arn`, `created_at`, `updated_at` and `archived_at`, with `type` set to `"memory_store"`. Comparing `id` and `name` with the intended store answers the question.

**"My parser expected `created_by` to be a string."**
In the sample response it is an object that identifies an AWS IAM role:

```json
"created_by": {
  "arn": "arn:aws:iam::111122223333:role/ExampleRole",
  "role_id": "AROAEXAMPLEID",
  "type": "role_actor"
}
```

**"My parser expected `backend` to be a string too."**
That field is also an object in the sample, with the value `{"type": "managed"}`. The word `managed` sits under its `type` key.